A product designer works on a desktop client for the Model Context Protocol (MCP). During testing, a connected server pauses in the middle of a tool call and asks the client to run a model generation. She searches for the official dialog that she is supposed to build for this moment and finds none.

What she saw is MCP Sampling, which lets servers implement agentic behaviors by allowing LLM calls to occur nested inside other MCP server features. No official dialog exists because the protocol does not mandate a user interaction model. Implementations may expose sampling through any interface pattern that suits them, so a side panel or a modal is her choice. There SHOULD still always be a human in the loop who can deny requests. Sampling is deprecated as of protocol version `2026-07-28`, so new implementations SHOULD NOT adopt it.